Five kinds of rep action can be selected when counting or listing actions in Common Room analytics. They are `contactsResearched`, `recordsActioned` and `recordsAddedToSep`, plus the two task values `tasksMarkedDone` and `tasksDisqualified`. As listed by the Common Room plugin's roi-attribution skill, these are the values that go into `filters.repMetrics` on a `commonroom_query_analytics` call.